**Which key and scope read Security posture events?**

*Scope needed for reading Security posture attestation events from the Compliance API Activity Feed?*

Either `read:compliance_activities` or `read:org_audit` works; you need one of them, not both. The scope has to be on a Compliance Access Key, and that key must cover the organization whose events you want to read. The Compliance API also has to be enabled. When you set up a reader for `org_security_control_attestation_updated` activities, the type that records attestation changes on the Security posture page, check three things: the Compliance API is on, the Compliance Access Key covers the right organization, and the key carries one of those two scopes.